**Outage email in /draft-response: which fields?**

The outage or incident template in the `/draft-response` skill of Anthropic's customer-support plugin has four labeled fields:

```
**What happened:** [Clear, non-technical explanation]
**Impact:** [How it affects them specifically]
**Status:** [Current status — investigating / identified / fixing / resolved]
**ETA for resolution:** [Specific time if known, or "we'll update every X hours"]
```

The first field explains the problem in clear language without technical detail. Impact is written for the particular customer receiving the message. Status takes one of four stages: investigating, identified, fixing or resolved. For the ETA, you give a specific time when you have one, and otherwise promise an update every X hours.